**Can I keep my runner's lifecycle hook scripts in an ordinary writable folder? I figured Claude Code sessions run as a different user and can't touch them.**

That assumption doesn't hold. In a Claude Code self-hosted environment (public beta on Team and Enterprise plans), lifecycle hooks, the scripts that replace stages of the runner's per-session pipeline, run with the runner's own privileges. The session child processes share that same UID, so a folder the runner's user can write to is open to session code as well.

Protect the directory you pass to `--hooks-dir` or `SELF_HOSTED_RUNNER_HOOKS_DIR` in one of two ways: mount it read-only, or bake it into the image. The aim of both is that code running in a session can't modify your hooks.